**Matching a tool's output to the request that asked for it**

Every output sent back through the Claude API names the tool call it answers. The link is the `id` on Claude's `tool_use` block, copied into the reply. The Claude Cookbook's extended-thinking example on Claude Sonnet 5.5 does this in Python for its mock weather tool, converting the function's dictionary into a JSON string and wrapping it with that ID:

```python
tool_results.append(
    {
        "type": "tool_result",
        "tool_use_id": tool_use_block.id,
        "content": json.dumps(tool_result),
    }
)
```

The field that carries the link is `tool_use_id`, inside a block of type `tool_result`.